**Teaching a commit style with two pairs and a rule**

To get commit messages in the style "type(scope): brief description, then detailed explanation", a skill can show worked cases before stating that rule. The input "Added user authentication with JWT tokens" is paired with a message headed `feat(auth): implement JWT-based authentication`. The input "Fixed bug where dates displayed incorrectly in reports" is paired with one headed `fix(reports): correct date formatting in timezone conversion`. This sample demonstrates the Examples Pattern in `output-patterns.md`, a reference of the skill-creator skill in Anthropic's anthropics/financial-services repository.